**Two credentials, and only one fits the storage calls**

Onboarding a customer and connecting that customer's bucket call for different credentials. Set the onboarding credential aside when you reach the bucket, and pick one from the instructions for authenticating storage requests to match the cloud, either Amazon S3 or Google Cloud Storage. The requests themselves aren't a separate set. On Claude Platform, a customer's Enterprise Frontier Safeguards (EFS) bucket is set up through the calls in the Admin API steps for customer-owned storage.